**Q: Personal Finance shows "Claude can't read this bank." My usual fix is to remove the connection and start fresh. Should I unlink it?**

Not first. Link the bank again with "Link another account." If Claude asks, choose "Switch to the new link," which replaces the old sign-in, or "Keep both" if that isn't offered. If the old entry is still listed afterward, unlink it then. There is one exception: Personal Finance allows up to 16 banks, so if you already have 16, unlink this bank first and then link it again. Order matters especially with a single bank, because unlinking your last one permanently resets the dashboard. The feature is in beta on Pro, Max, and Ultra plans in the US only.